# Briefing: kept settings and disabled destinations in Anthropic telemetry export

**Subject.** The `anthropic_beta_telemetry_destinations` data source in Anthropic's Terraform provider (public beta) describes telemetry destinations, which are registered OTLP/HTTP endpoints that receive data from the API. Some values it returns can be present without currently being in effect.

**The trace settings.** Under `items.traces` sit four read-only attributes covering the traces a destination receives: `content_mode` (String), `enabled` (Boolean), `endpoint_url` (String) and `max_content_bytes` (Number).

**Traces switched off.** `traces.enabled` indicates whether the destination receives traces. A false value does not wipe the configuration, since the destination holds on to its other settings. Seeing those settings filled in is no proof that traces are flowing.

**A limit waiting to apply.** `max_content_bytes` bounds the content in one exported span, meaning model prompts and responses and tool inputs and outputs. While `content_mode` is `metadata_only`, the destination preserves this value, but it starts to apply only once `content_mode` is `content`.

**A disabled destination.** The `state` attribute reports whether the destination receives deliveries, with nested `enabled` and `disabled` attributes. Inside `disabled`, the read-only `reason` shows who turned the destination off, a caller or the API, and gives the cause when it was the API. Its nested attributes are:

- `caller`
- `invalid_address`
- `redirect`
- `sustained_failure`

**What Terraform leaves alone.** Terraform does not change `state`. Re-enabling a destination that the API disabled is done in the Console or through the API.